**Q: I already handle `sources.guest_policy` on the Anthropic provider's `anthropic_beta_claude_tag_slack_workspace` Terraform data source. Am I right that `sources.instructions` and `sources.model` use the same level names?**

Yes. In that data source, `sources` reports which settings level each value in `settings` comes from, and all three members share six read-only nested attributes: `default`, `slack_channel`, `slack_default`, `slack_grid_channel`, `slack_parent_channel` and `slack_workspace`.

The outer shape differs in one case. `sources.model` and `sources.guest_policy` are each a single set of attributes naming the level that the setting comes from. `sources.instructions` is a list of attributes, holding every level that contributes text to `instructions`, broadest first, in the order their text is joined. That list is empty when no level contributes.